Evidence that Anthropic used an organization's encryption key lives on the organization's own cloud side. With customer-managed encryption keys (CMEK) enabled, key use shows up in CloudTrail, Cloud Audit Logs, or Azure Monitor, and those entries let the organization confirm usage patterns independently. They should not be read as one line per human view of content, which is what Access Transparency events provide. These three services are the cloud KMS (key management service) audit logs for CMEK.